**Checking whether a Windows PC's SSH client is new enough**

Ingrid staffs the help desk at an architecture firm. A colleague's Claude Desktop shows `Host key can’t be checked` on Windows, and Ingrid wants a quick test before she changes anything.

The message appears when Claude Desktop connects with its built-in SSH client instead of Microsoft's OpenSSH client. To see whether Microsoft's client qualifies, Ingrid opens PowerShell and runs:

```powershell
ssh -V
```

Two things must be in the output: the text `OpenSSH_for_Windows_` and a version of 9.4 or later. Any other output means that the client has to be installed or updated. She should run the check in PowerShell, because Desktop doesn't use the `ssh` in Git Bash or WSL.

A passing version is one of two checks. If Desktop came from the Microsoft Store, it also has to be installed with the download buttons on the Desktop page.